**How to get from growth rates to free cash flow with the dcf-model skill**

These steps follow the dcf-model skill, which guides Claude through discounted cash flow models in the model-builder plugin of Anthropic's financial-services repository.

1. **Shape growth over time.** Set higher growth in years 1-2 to reflect near-term visibility. Moderate it gradually toward the industry average in years 3-4, and let it approach the terminal growth rate from year 5 on.

2. **Model three scenarios.** The skill's example ranges are 8-12% growth for a conservative Bear case, 12-16% for the most likely Base case and 16-20% for an optimistic Bull case.

3. **Keep three expense lines.** Sales & Marketing (S&M), Research & Development (R&D) and General & Administrative (G&A) each stay separate. Typical shares of revenue are 15-40% for S&M depending on business model, 10-30% for R&D at technology companies and 8-15% for G&A, which shows leverage as the company scales.

4. **Use revenue as the base.** Every percentage is taken on revenue, never on gross profit, and should decline as revenue scales. That decline is operating leverage.

5. **Compute operating profit.** EBIT (earnings before interest and taxes) = Gross Profit - Total OpEx, where OpEx means operating expenses.

6. **Build unlevered free cash flow in order.** D&A is depreciation and amortization, CapEx is capital expenditure and NWC is net working capital.

```
EBIT
(-) Taxes (EBIT × Tax Rate)
= NOPAT (Net Operating Profit After Tax)
(+) D&A (non-cash expense, % of revenue)
(-) CapEx (% of revenue, typically 4-8%)
(-) Δ NWC (change in working capital)
= Unlevered Free Cash Flow
```